A message bus is a multi-agent coordination pattern built on a shared communication layer. As Anthropic describes it in "Multi-agent coordination patterns" (April 10, 2026), agents interact through two primitives: publish and subscribe. Each agent subscribes to the topics it cares about, and a router delivers the messages that match. New agents with new capabilities can begin receiving relevant work without anyone rewiring the existing connections.